A warehouse operations director wants to see how a new routing agent copes with real daily orders, but she is not ready to let its decisions move a single pallet.

Anthropic's forward deployed engineering (FDE) playbook of December 2026 calls this stage production shadow mode, step 10 of its process. With the production stack in place, the agent runs on live cases alongside the current process, and nobody acts on its outputs. Subject matter experts (SMEs) grade the agent and the current process on the same rubric. Agent errors found this way are added to the golden dataset, the set of real cases the agent is measured against, and the team continues hillclimbing, refining the agent's instructions against those cases. Shadow mode also builds confidence before go-live, measures cost and latency, and surfaces integration problems that never appear in a test environment.